**Are hooks just tools that Claude calls?**

*I keep seeing "hooks" in the Claude Agent SDK for Python and figured they're another kind of tool the model decides to use. Right?*

Not quite, and the difference lies in who does the calling. A custom tool is a Python function offered to Claude, which invokes it as needed. A hook is also a Python function, but the Claude Code application invokes it, not Claude the model, and it does so at specific points of the Claude agent loop. That makes hooks suited to deterministic processing and to giving Claude automated feedback. One example is a `PreToolUse` hook that inspects a Bash command and denies it when it matches a forbidden pattern.